**Output styles in Claude Code**

Output styles were released in Claude Code 1.0.81 on August 14, 2025. The release included two new built-in output styles that were described as educational. One was named "Explanatory" and the other was named "Learning". Because both were built in, they came with Claude Code itself from that version, the same one that launched the output styles feature.